# Runbook: creating a staging agent with a tagged request

Our staging gateway expects two extra HTTP headers on calls to the Claude API. This runbook creates an agent with the `ant` CLI (agents are in beta, under `beta:agents`) and keeps its ID for later steps.

**Preconditions.** Install the latest version of `ant`, because `ANTHROPIC_CUSTOM_HEADERS` depends on it. The procedure does not apply to Claude Models on Google Cloud (Anthropic managed), where the CLI ignores that variable and custom headers cannot be sent.

**Step 1. Create the agent.** `GATEWAY_URL` is our own variable holding the gateway's address.

```bash
AGENT_ID=$(ANTHROPIC_CUSTOM_HEADERS="X-Team: docs
X-Environment: staging" ant beta:agents create \
  --base-url "$GATEWAY_URL" \
  --name "My Agent" \
  --model '{id: claude-opus-5-6}' \
  --transform id --raw-output)
```

Headers are written as `Name: value`, one per line. `--transform id` picks the ID out of the response, and `--raw-output` drops its JSON quotes so that `AGENT_ID` holds the bare string.

**Step 2. If the gateway objects,** add `--debug` to see which headers the command sends.

**Why the variable is not exported.** An exported `ANTHROPIC_CUSTOM_HEADERS` also reaches other programs in the same terminal that read it, among them Claude Code and programs built on the SDK, and they would send the staging headers too. The runbook sets it in front of the single command instead.

**Why the address is a flag.** Some operators add `--profile` to use a named profile. Unless a key or token is piped to the command, a request made with `--profile` ignores `ANTHROPIC_BASE_URL`, along with any `Authorization` or `X-Api-Key` line in the custom headers. The gateway should then be named by `--base-url` or by the profile's `base_url`.